**Example prompt: budget scenario comparison in Claude chat**

This prompt asks Claude, in chat, for an interactive comparison of budget scenarios:

"We might lose our $400K federal grant next year. Current budget is about $2.1M: Roughly 60% programs, 25% ops, 15% fundraising. Show me three scenarios side by side: We lose the grant, we stay flat, it grows a bit. I want to flip between dollars and percentages, and if I click a scenario give me the one-line version of what it actually means."

It supplies the possible change, the total, the split, the scenarios and the interactions wanted.